# Questions and Answers Before Releasing a Zoom Meeting SDK Web Update

The answers below come from the Meeting SDK Web preflight runbook in the Zoom plugin for Claude, a partner-built plugin in the anthropics/knowledge-work-plugins repository.

**In what sequence does the preflight run?**
Five confirmations come first: integration surface, required credentials, lifecycle order, event/state handling, and cleanup with upgrade posture. Quick probes follow, then a fast decision tree. Source checkpoints, which list official Zoom docs and raw docs in the repository, close the runbook.

**Can SDK and API names be assumed to stay the same?**
No. In the runbook's words, "SDK/API names can drift by version; validate current names against docs/raw-docs before release."

**Is there a recurring version check?**
Yes. Ahead of release updates, quarterly version enforcement windows should be re-checked.

**What counts as clean teardown?**
The app leaves the meeting, releases SDK resources cleanly, and removes listeners and subscriptions as the component or app is torn down.

**Which state handling deserves review?**
Meeting and session state changes should be tied to participant identity and role. Transitions for reconnecting and for the waiting room need explicit handling. Handlers of every kind (callback, promise and event) should stay idempotent, so that a repeated call does not produce a duplicate action.

**What do the quick probes test?**
There are three. One verifies that init/auth succeeds prior to any attempt to join or start. Another confirms that the join/start flow completes once on the target platform without stale state. The last checks that audio, video and share, the core media controls, respond to expected events.